Voice processing uses more power than text, which makes a low battery one thing to rule out when Claude's spoken answers stutter or drop. An unstable internet connection is another, and so are other apps that take up a large share of the device's resources. Charging up, confirming the connection is steady, and closing those apps are the recommended steps for choppy or interrupted responses in Claude's voice mode.